**Interview question: stream Claude to a web page without shipping the key**

*The prompt.* A candidate is told that a TypeScript back end calls Claude through `@anthropic-ai/sdk`, and that a web page must show the answer while it is being generated. The browser may not hold an API key.

*A weak answer.* The candidate invents a format for chunks, writes an encoder for the server and writes a matching parser for the page. That work is unnecessary, since the Claude TypeScript SDK already contains both ends of a server-to-browser relay.

*A strong answer.* The server makes the Claude call and returns the stream as the response body:

```typescript
const stream = client.messages.stream({
  model: "claude-opus-5-6",
  max_tokens: 64000,
  messages: [{ role: "user", content: "Write a story" }],
});
return new Response(stream.toReadableStream());
```

The page takes the response `res` from that endpoint and rebuilds an SDK stream object from its body:

```typescript
import { MessageStream } from "@anthropic-ai/sdk/lib/MessageStream";

const relayed = MessageStream.fromReadableStream(res.body!);
relayed.on("text", (text) => console.log(text));
const message = await relayed.finalMessage();
```

No API key is involved in the browser. The candidate should know the import path, `@anthropic-ai/sdk/lib/MessageStream`, and the two things the rebuilt object offers: `.on("text")` for text as it arrives, and `finalMessage()` for the completed message.

*The follow-up.* Ask what else travels over that connection. The correct reply is everything: the relay forwards every event unfiltered, so thinking and tool calls reach the browser together with the text. A page that subscribes only to `text` has still received the other events. When users shouldn't see thinking or tool calls, the server should send only the text.